New clients arrive weekly at an insurance-quote drafting tool, and each engineer sets them up a little differently. The team lead wants a fixed sequence.

The company offers Enterprise Frontier Safeguards (EFS), a beta (Google Cloud's Preview) that stores retained data in its own bucket, on Claude Models on Google Cloud (Google managed). For a new end customer who uses the platform's product and bucket, the order is:

1. Download Anthropic's eligibility list and match the end customer against it, keeping the `elst_` ID.
2. Create their user profile and mark it as eligible.
3. Confirm that `programs.efs.status` is `active`.
4. Send a test request with the profile's ID and check that it reaches the bucket.

Onboarding changes for special cases: an existing profile, buying API access from the platform, serving Claude to their own customers, needing their own bucket, or products whose users can't prompt the model.